**Decision guide: what to ask the WeInc connector for**

WeInc is a connector that publishes websites from a Claude chat. The right request depends on what you have and what you want changed.

**Claude made a page and you want it on the web as it is.** Say "put this page online". WeInc turns that exact page into a hosted website that has its own web address and a contact form, and messages sent through the form reach you. You skip downloading files and arranging hosting.

**You want a domain name but do not have one.** Ask whether the name is free and what it costs per year. The chat only gives you this information; nothing is bought there.

**You already own a domain.** Ask to connect it. Claude tells you the one setting to change at the place where you bought the domain, and it checks when your site is live at that domain.

**You need to alter wording or details.** Make the change by chat. This covers rewording a headline, updating your hours, renaming a service and translating the site.

**You want to add something.** Chat handles this as well: a service, a product, a question, or a WhatsApp or Call button.

**You want a bigger design change.** The request opens in the WeInc editor, ready for you to confirm.

**You regret an edit.** Every change stores an undo point, which is a saved state to return to.